`stop_reason` cannot reveal whether a Claude Managed Agents turn was cut short by `user.interrupt`. The platform has no stop reason specific to interruptions, so an interrupted turn reports `end_turn`, exactly as a turn that completed by itself does. A drain loop, meaning code that reads events until the turn ends, has to rely on its own state and remember that it sent the interrupt.